**My Claude Code lead session ended, but the agent team's teammates are still running in tmux. How do I stop them?**

That depends on where you started the lead, the main session that coordinates the team in this experimental feature. If you launched the lead inside tmux, the teammate panes live in your own tmux window, and you stop them by closing those panes. If you launched the lead outside tmux, the panes are in a session named `claude-swarm` on a separate tmux server. You reach that separate server with tmux's `-L` flag, using its socket name, which is `claude-swarm-` followed by the lead's process ID.